Claude Code includes a Claude API skill, and one of its uses is adding prompt caching to an integration that already calls the Claude API. The whole request fits on one line, typed into Claude Code:

```text
/claude-api add prompt caching to this integration
```

Prompt caching lets repeated context at the front of a request be read from a cache at a small, model-dependent fraction of the input price. The skill serves as the alternative to automatic caching, in which the platform places cache breakpoints itself.